**Signing in to Vertex AI without personal gcloud credentials**

Every new hire on Tomás's data platform team loses part of the first morning to setting up personal gcloud credentials before Claude Code will work. The company uses Vertex AI, and Tomás maintains a setup checklist just for this step.

Claude Code 2.1.340 (December 8, 2026) added Google sign-in to the `/login` command. It is for organizations that meet two conditions: they use Vertex AI, and they are managed in Anthropic's Enterprise Admin Console. For those organizations, the Google sign-in is used instead of the person's own gcloud credentials.

Tomás's company meets both conditions, so a new hire on version 2.1.340 or later starts Claude Code, types `/login` and signs in with Google. An organization that uses Vertex AI but isn't managed in the Enterprise Admin Console falls outside what this release added.